**Is drawing on the screen in Zoom Cobrowse something both sides can do? I assumed each side has its own switch.**

You assumed correctly. In the Zoom Cobrowse SDK the customer and the agent can both draw on the shared screen, and the zoom-cobrowse-sdk skill in the partner-built Zoom plugin shows one setting for each role:

```javascript
const settings = {
  allowAgentAnnotation: true,      // Agent can draw
  allowCustomerAnnotation: true    // Customer can draw
};
```

`allowAgentAnnotation` covers the support agent, while `allowCustomerAnnotation` covers the person whose page is being shared. On the customer page, this `settings` object is the first argument passed to `ZoomCobrowseSDK.init(settings, callback)`.